**Can my company itself get verified in the Claude directory, apart from any one connector?**

Yes. An organization can ask for Verified status for itself in Anthropic's directory of plugins and connectors. To make the request:

1. Open the developer portal at claude.ai/directory/manage and go to the **Submissions** page.
2. Select **Help and appeals**.
3. Select **Request verified**.

The request needs a paid plan and a proven domain, and a person at Anthropic decides it. Keep in mind that the organization's Verified status is separate from the Verified label on a connector listing. That label has no application of its own, and Anthropic decides which listings get it.